A research software specialist has been asked to review how the instructions for writing intervention details are worded, without reading through the entire workflow.

In the clinical-trial-protocol-skill from Anthropic's life-sciences repository, each step is an independent subskill, a separate instruction file kept in the `references/` directory:

```
references/
├── 00-initialize-intervention.md    # Collect device or drug information
├── 01-research-protocols.md         # Clinical trials research and FDA guidance
├── 02-protocol-foundation.md        # Protocol sections 1-6 (foundation, design, population)
├── 03-protocol-intervention.md      # Protocol sections 7-8 (intervention details)
├── 04-protocol-operations.md        # Protocol sections 9-12 (assessments, statistics, operations)
└── 05-generate-document.md          # NIH Protocol generation
```

The number at the start of each name matches its step, from 0 to 5. For intervention details she opens `03-protocol-intervention.md`. The last file, `05-generate-document.md`, handles NIH protocol generation.